"I need to follow up on the ACME Corp invoice payment," a freelance illustrator types into her email assistant. Her developer friend wonders how the assistant should turn that sentence into a concrete offer rather than general advice.

In the email-agent demo of the claude-agent-sdk-demos repository, the Actions Specification (v2) has the chat agent spot a specific need during conversation. In its example, the agent searches the mail and finds that Invoice #2024-001 is 15 days overdue. It then creates an action instance, meaning a reusable template paired with exact parameters, by placing a special format in its chat response. The TypeScript shape is given as conceptual:

```typescript
{
  type: "actions",
  actions: [
    // one or more action instances
  ]
}
```

Each entry in `actions` later becomes a button that the user can click.